A project that already depends on Anthropic's Rust library for the Claude API (in beta) may later need something optional, such as a mock client for its tests. Extras of this kind sit behind Cargo features, the crate's opt-in switches, and enabling one takes a single command: `cargo add anthropic` followed by the `--features` flag and the feature's name. For the mock client, whose feature is `test-util`, that is:

```bash
cargo add anthropic --features test-util
```

In general form, the command reads `cargo add anthropic --features <feature>`.